# Class-based tools in the Claude Java SDK

The tool runner is a beta feature of the Claude SDKs that runs tools when Claude calls them and manages conversation state. In Java, its unit of work is the `BetaRunnableTool`, which joins two things: an input class, describing what Claude may pass, and a function, which executes on each call.

The input class carries the whole description of the tool. A `@JsonClassDescription` annotation on the class supplies the tool description, and a `@JsonPropertyDescription` on each public field explains one parameter. From the class, the SDK works out the JSON schema, the parsing of the input and the tool's name, which is the class name in snake case. The SDK also sets `strict: true` on the tool, the marker for strict tool use.

```java
@JsonClassDescription("Get the current weather in a given location")
static class GetWeather {
    @JsonPropertyDescription("The city and state, e.g. San Francisco, CA")
    public String location;

    @JsonPropertyDescription("Temperature unit, either 'celsius' or 'fahrenheit'")
    public String unit;
}

static class WeatherService {
    String currentWeather(String location, String unit) {
        return "{\"temperature\": \"20°C\", \"condition\": \"Sunny\"}";
    }
}

void main() {
    WeatherService weatherService = new WeatherService();

    BetaRunnableTool getWeather = BetaRunnableTool.of(
        GetWeather.class,
        input -> BetaToolResultBlockParam.Content.ofString(
            weatherService.currentWeather(input.location, input.unit)));
}
```

By the time the function runs, parsing is finished: `input` is a `GetWeather` instance, and `input.location` is an ordinary field read. The function's result type is `BetaToolResultBlockParam.Content`, so a string passes through `BetaToolResultBlockParam.Content.ofString()` on the way out.

Since the function is a lambda, it can reach objects that the application already holds. Here it uses `weatherService`, which stands in for something like a database client or an API wrapper.